Working with a Justworks member roster inside Claude involves several named tools. Listing members is matched by `list_members`, getting one by ID by `get_member_by_id`, and inviting one by `invite_member`. Custom field values for a member ID are the subject of `list_custom_field_values_by_member_id`, and health enrollments have their own tool, `list_health_enrollments`. Each of these comes from the Justworks Official MCP Server in the Claude marketplace.